# Decision Guide: Picking a Starting Point in the Bio-Research Plugin

The `start` skill of Anthropic's bio-research plugin (repository anthropics/knowledge-work-plugins) ends by having Claude ask what the researcher is working on today and suggest five starting points. Earlier, it lists the plugin's five analysis skills: Single-Cell RNA QC, scvi-tools, Nextflow Pipelines, Instrument Data Converter and Scientific Problem Selection. This guide sets the two lists side by side. Names that begin with `~~` are placeholders for connected tools.

**If you want to review the literature,** the suggested request is "Search ~~literature database for recent papers on [topic]".

**If you have sequencing data,** two requests are suggested: "Run QC on my single-cell data" and "Set up an RNA-seq pipeline". Single-Cell RNA QC does quality control for scRNA-seq data with MAD-based filtering. Nextflow Pipelines runs nf-core pipelines for RNA-seq, WGS/WES and ATAC-seq. For deep learning on single-cell omics, the scvi-tools skill covers scVI, scANVI, totalVI and PeakVI, among others.

**If the work is drug discovery,** the suggestions are "Search ~~chemical database for compounds targeting [protein]" and "Find drug targets for [disease]".

**If lab instrument output needs standardizing,** ask "Convert my instrument data to Allotrope format". The Instrument Data Converter skill converts instrument output to Allotrope ASM format.

**If the open question is research strategy,** try "Help me evaluate a new project idea". Scientific Problem Selection supplies a systematic framework for choosing research problems.

Once the suggestions are made, the `start` skill directs Claude to wait for the user's response and then guide them to the appropriate tools and skills.